The `ExpiresAt` property of `FileMetadata` is where C# code reads the expiry time after a Claude Files API upload. If `temporary` is the `FileMetadata` returned by `client.Files.Upload`, this line prints the file's ID and its expiry:

```csharp
Console.WriteLine($"{temporary.ID} {temporary.ExpiresAt}");
```

Through `client.Files` with no beta header (Anthropic C# SDK 12.41.0 or later), `ExpiresAt` is `null` for a file that has no expiry. Requests that still send the old `files-api-2025-04-14` header behave differently: the field comes back only when an expiry is set.